Dmitri packages data pipelines as container images on Linux and uses Podman without root. He asks Claude Code to build an image after a dependency change, and Podman answers:

```
cannot clone: Operation not permitted
```

His Claude Code setup has Bash sandboxing on, so Claude's shell commands run in a sandbox. Rootless Podman creates user namespaces, and on Linux and WSL2 such programs can fail inside a sandboxed command.

The `sandbox.excludedCommands` list solves this by letting matching commands run outside the sandbox. Dmitri needs only builds, so he adds a pattern that matches just those:

```
podman build *
```

He avoids a broader pattern, because commands that match an entry in this list can run unsandboxed, with the same access to files and hosts that he has.